A commercial landlord's developer wrote a Python loop that starts one agent session per lease, waits, and stitches three hundred summaries together by hand. The loop breaks whenever the task changes shape.

Dynamic workflows in Claude Managed Agents suit work with many pieces, such as reviewing hundreds of documents. The feature launched in beta on October 9, 2026, with the `managed-agents-2026-04-01` beta header. A workflow is a program that runs many agents in phases and combines their results. The agent writes that program itself, and the server runs it in the background as a workflow run.

The developer turns it on through the agent's `multiagent` field:

```json
{"type": "multiagent_20261001", "workflows": {"type": "enabled"}}
```

The system prompt then tells the agent when to start a run, for example whenever it receives a full folder of leases.